No discount, credit, free service or priority slot should appear in a message to a lapsed customer unless the business owner can honor it. Claude is therefore instructed to ask first which options are available: something like a discount or free check-up, a personal note with no offer, or a call from the owner. The sample question recommends the call for the four highest-value names, because an email to someone who spent USD 9,000 "reads as a mailing list." These instructions are in the review-reputation skill of Anthropic's Small Business plugin.